**Our team tracks Pulse metrics in Tableau, and I'm curious whether the Tableau plugin for Claude touches those at all. What are the tools called?**

The Tableau plugin for Claude includes three Pulse metric tools, and all three names begin with "list":

- list-all-pulse-metric-definitions
- list-pulse-metric-definitions-from-definition-ids
- list-pulse-metrics-from-metric-definition-id

Reading the names, the first lists all Pulse metric definitions, the second lists definitions from definition IDs, and the third lists Pulse metrics from a metric definition ID. The endings are easy to mix up: the second name ends in the plural "ids" and the third ends in the singular "id." Tableau makes the plugin, which is listed in the Claude marketplace.